# Decision Guide: Template, Checklist or Question?

The job-post-builder skill in Anthropic's Small Business plugin gives each drafting phase a reference file: Phase 3 for the job post, Phase 4 for the interview guide and Phase 5 for the offer letter. How Claude is to use that file depends on what the user already has.

**Did Phase 2 find an existing document of this kind?**

- *No.* The reference file acts as the full template, and Claude is told to build the document from scratch. A merge question, which asks whether to add components the user's version lacks, would have no purpose here. With nothing to merge, none is asked.
- *Yes.* The reference file takes a smaller role. In the skill's words, "The user's format is the source of truth. The reference file is a checklist, not an override."

**Does the draft merge question meet the skill's standard?** Three tests apply:

- It is short.
- It is specific about what is missing.
- It is easy to decline.

**Does it follow the pattern of the samples?** The skill's sample questions first note what the document already has, then name what is absent, then ask whether to add those parts or keep the current format. The Phase 3 sample does all three in two sentences:

> "Your existing JD has a responsibilities section and requirements list, but I didn't see an opening hook or a description of what success looks like in year one. Want me to add those, or keep it to your current format?"

The closing offer to keep the current format gives the user a direct way to decline.